Raj is writing an onboarding guide for new sales hires whose team works with Apollo.io through Claude. He asks a colleague what special commands they must memorize, so he can put them on a cheat sheet.

The Apollo plugin for Claude Code and Cowork is used through plain-language requests, so his sheet can hold ordinary sentences. The plugin's marketplace listing supplies one example prompt for each of its three skills.

For contact enrichment, the example is "Who is the CEO of Figma?" For prospecting, it is "Find me 20 CFOs at Series B fintech companies in the US with over 200 employees." For sequence loading, it is "Find and enroll decision-makers at my top 10 target accounts into my Q1 outbound sequence."

The prospecting prompt states a count, role, funding stage, industry, country and company size in one sentence.